The entertainment example in Claude Commerce Agents, Anthropic's anthropics/commerce-agents repository, includes a ticketing engine that enforces hold limits, expiry and ownership in the backend. It follows the repository's pattern for ordered flows, in which the backend keeps state by session and raises its own exception class when a call arrives out of sequence. The example's executor subclass passes the engine's messages along to the model.